Returning a workspace to its organization's rate limit for one limiter type on the Claude API means clearing the workspace override, which is done by sending `null` for that type. Sending an integer from 0 to 9007199254740991 does the opposite and sets the override. Both go in the `value` field of a `limits` item in Set Workspace Rate Limits (`POST /v1/organizations/workspaces/{workspace_id}/rate_limits/{rate_limit_id}`). This body clears the `requests_per_minute` override:

```json
{
  "limits": [
    {
      "type": "requests_per_minute",
      "value": null
    }
  ]
}
```